An airline's engineering group runs a maintenance-log summarizer on Amazon Bedrock and a crew-scheduling helper on Claude Models on Google Cloud (Google managed). The lead developer wants the same Anthropic safeguards program on both and can't tell whom to ask.

For Enterprise Frontier Safeguards (EFS), which is in beta, the answer depends on the platform:

- **Amazon Bedrock:** access comes through AWS.
- **Claude Models on Google Cloud (Google managed):** access comes through the company's Anthropic account team. A company with no account team contacts the Anthropic sales team at https://claude.com/contact-sales.

So the airline makes two approaches. It goes to AWS for the log summarizer, and it goes to its Anthropic account team, or to sales, for the scheduling helper. The Google route described here is specific to the Google-managed offering. The Anthropic-managed offering on Google Cloud uses an application in Anthropic's Verification Portal.